Two features in a spreadsheet add-in run on Claude: one writes formulas whose results show up in the cells, and the other gives open-ended advice on structuring a budget. The team hopes a second model acting as reviewer could let both run more cheaply.

Only the formula feature matches the documented exception for tasks with a visible, checkable artifact. The reason is that verification transfers between models while capability does not. A reviewing model can check an output that sits in front of it, but it can't hand its skill to the model doing the work.

So in an eval-driven cost-reduction search, the formula writer qualifies for a preflight of a multi-model topology (a team of models), and the advice feature doesn't qualify on this ground. The reviewed setup must still beat the best single-model result across models and effort levels on the team's own eval.